The server Deployment of self-hosted Claude Managed Agents lives in the `cma-server` namespace on Kubernetes, and an upgrade looks up its name by label. Store the name, print it, and later use it to stop the servers:

```bash
server=$(kubectl -n cma-server get deployment -l anthropic.com/role=server -o jsonpath='{.items[*].metadata.name}')
echo "$server"

kubectl -n cma-server scale deployment/$server --replicas=0
kubectl -n cma-server wait --for=delete pod -l anthropic.com/role=server --timeout=90s
```

Empty output from `echo` means you should check that `kubectl` points to the right cluster. Run the last two commands only after the dispatcher and sandbox pods are stopped.